**A reasoning panel that turns blank after an Opus upgrade**

An app that showed summarized reasoning from Claude Opus 4.5 with thinking on has nothing to put in that panel once it calls Claude Opus 5.6 with default settings. The same holds for apps coming from Claude Opus 4.6 or 4.1, since those models also summarize reasoning by default when thinking is on. The newer model sends its `thinking` blocks empty. Filling them again takes one addition to the Messages API call, the `"summarized"` value of `display`:

```python
client.messages.create(
    model="claude-opus-5-6",
    max_tokens=16000,
    thinking={"type": "adaptive", "display": "summarized"},
    messages=[{"role": "user", "content": "..."}],
)
```